**Q: Effort and advisor usage are independent knobs on Claude, as far as I know. Can I tune them separately?**

They can interact, so watch both. With the advisor tool (beta), a smaller executor model runs the task and chooses when to consult a stronger model, and lowering the executor's effort can change that choice.

In Anthropic's SWE-bench Pro measurements on earlier models, one pairing consulted on most tasks at the default effort but on few tasks once effort was lowered. It then scored below the executor running alone at its default effort.

After any effort reduction, recheck the consult rate, meaning how often the executor calls the advisor. If it has collapsed, restore the executor's effort.